**A second check against a wrong subject prefix**

A misconfigured `subject_prefix` is a risk in any Workload Identity Federation rule that grants AWS workloads access to the Claude API. Pinning the AWS account ID adds another test that the token must pass. To do that, write a CEL expression in the rule's `condition` that looks in the token's `https://sts.amazonaws.com/` claim and matches its `aws_account` field.